Small fluctuations in a product metric are noise, so a review should spend its attention on the changes that are meaningful. Even when a movement deserves discussion, its cause should be stated cautiously and with the uncertainty admitted, since a correlation does not establish causation. Both cautions appear in the tips of the metrics-review skill from Anthropic's product-management plugin.